A user in the middle of a chat who wants to see which tools Claude can connect to does not have to leave the Claude interface. Clicking the + button at the lower left of the chat window and choosing Connectors brings up connectors to browse. The left sidebar offers another way in, under Customize > Connectors.